# Test plan: an internal access tool built on the Claude Admin API

**Scope.** The tool under test invites members to an organization and removes them by calling the Claude Admin API. It serves two customers inside the company: a Claude Console organization and a Claude Enterprise (claude.ai) organization.

**Case 1: key selection.** Configure both organizations. Where the tool uses an admin key, expect a Console Admin API key (prefix `sk-ant-admin...`) for the Console organization and an Enterprise Admin API key, created in claude.ai, for the Enterprise one. By default, sensitive actions in a Console organization, such as inviting a member, accept only an access token with the `org:admin` scope, so the Console invite path needs that token.

**Case 2: Console admin removal succeeds.** Simulate a successful response. Console organizations allow an admin to be removed through the API when the right credential is used, so the tool should record the removal as complete.

**Case 3: Console admin removal returns 400.** Simulate a 400 error for every credential. A few Console organizations behave this way, and swapping credentials doesn't help them. Expect the tool to stop retrying, flag the case for a person, and report that the admin still has access.

**Case 4: Enterprise admin removal.** Expect no API request at all. The Admin API can't remove admins from an Enterprise organization, so the tool should open a manual task.

**Case 5: invite aging.** Advance the clock to 22 days after an unaccepted invite was sent. Invites expire after 21 days, so the tool should treat this one as unusable. Confirm that the interface offers no field for a custom expiration, because the period isn't configurable.